A user asks for an agent that handles "whatever comes up this week." In Claude Managed Agents, an open-ended request like that gets no web access, and the developer explains to the user how to turn it on later. A job that is described as looking things up online is different, because it needs the web. The decision is recorded tool by tool: `web_fetch` and `web_search` each carry an `enabled` setting, written in the Go SDK as `Enabled: anthropic.Bool(true)` or `Enabled: anthropic.Bool(false)`. Anthropic's Go examples use false for both.